**Q: I use Claude Code through the VS Code extension. How do I rewind there, and what's the difference between rewinding and forking?**

Rewinding happens in the chat panel: hover over a message and click its rewind button. The options include these three, which differ in what they do to your files and your conversation:

- **Rewind code to here** returns files to their state before that message, subject to the limitations of checkpointing (Claude Code's tracking of Claude's file edits). The entire conversation is kept.
- **Fork session from here** begins a new conversation branch at that message and leaves file changes in place.
- **Fork session and rewind code** begins a new branch and also reverts files to before that message.